A developer at a property management firm pulls readings from photos of utility meters and passes them to an outside billing API. Her logs show replies that her parser rejects and tool calls that fail because their shape is wrong.

Anthropic says that structured outputs, a Claude Developer Platform feature announced on November 14, 2025 for Claude Sonnet 4.5 and Opus 4.1, lets developers eliminate both problems: schema-related parsing errors and failed tool calls. It does this by making Claude's responses conform to a schema that the developer defines. Anthropic lists three kinds of work where this applies: extracting data from images, orchestrating agents and integrating with external APIs. Her pipeline involves the first and third. She can provide a JSON schema in the API request for the readings and define tool specifications for the billing calls.